**Worked example: one policy sentence, two JSON rules**

The Claude Cookbook guide "Content policy enforcement with Claude" builds a Python pipeline in which Claude compiles written policy into JSON rules that a deterministic engine evaluates. Its helper `compile_single_rule` handles one sentence at a time. In the guide's run, on synthetic data that is not compliance guidance, the input was:

> Sign-up bonus offers greater than $1000 must be flagged for review, and in New Jersey they are blocked outright.

Two rules came back. The first one reads:

```json
{
  "id": "custom_signup_bonus_over_1000_review",
  "policy_ref": "custom",
  "policy_text": "Sign-up bonus offers greater than $1000 must be flagged for review.",
  "action": "flag",
  "uses_llm_fields": true,
  "scope": {"not": {"field": "state", "op": "eq", "value": "NJ"}},
  "when": {"field": "signup_bonus_over_1000", "op": "eq", "value": true}
}
```

`scope` says where a rule applies, and `when` says what makes it fire. Each condition names a field, an operator and a value, and a `"not"` wrapper negates it. The second rule, `custom_signup_bonus_over_1000_nj_block`, has an identical `when`, the action `"block"` and the un-negated scope `state eq "NJ"`. An ad outside New Jersey is therefore flagged by the pair, and one inside it is blocked.

The field `signup_bonus_over_1000` did not exist before, so the compiler created it as a derived field, meaning a value that the model judges during extraction. It has `"type": ["boolean", "null"]`, `"source_policy": "custom"` and a prose `judge` instruction, and both rules declare their reliance on it with `"uses_llm_fields": true`.

That instruction covers all three answers. True means a sign-up bonus above $1000, such as "$1,500 welcome bonus". False means no bonus, or one of $1000 or less. Null means a bonus whose value cannot be determined, such as "huge welcome bonus". For "up to" offers the maximum amount counts, and non-USD amounts are converted at an approximate rate.